# Troubleshooting Claude Tag: "Claude isn't acting as me in the channel"

Claude Tag is Anthropic's hosted Slack app, where tagging `@Claude` starts a Claude Code session. The symptoms below surprise people who tag Claude in a Slack channel and expect their own identity to carry over.

## The pull request doesn't come from my account

This is expected. A pull request that Claude Tag opens from a channel comes from the Claude GitHub App rather than from you. The thread's session runs under an agent identity of its own, either in a sandbox that Anthropic runs or in the environment your organization pins.

## A query against a connected service didn't use my permissions

Channel sessions work through service accounts that an admin provisions for Claude. A connected service is queried with the channel's credentials regardless of which member made the request. To change what sessions can reach for everyone, ask an admin to add a connection, a change that applies to every session in the channel.

## The API keys from my shell aren't available

A session can't read your machine, so your shell environment never loads. Access to your organization's tools comes from connections, which an admin gives to Claude. The secrets are applied by Agent Proxy, which attaches credentials at the network boundary, outside the sandbox.

Asking an admin to place a key in an environment variable is the wrong fix, because those values are readable in every session on the environment. Request that the secret be added as a connection instead.